A genealogy website lets members paste decades of transcribed family letters into one prompt and watch Claude's tool calls appear as they are generated. The site's organization already has a zero data retention (ZDR) arrangement with Anthropic, and the developer has been splitting the letters into small requests, unsure whether very long prompts are covered.

Splitting is unnecessary for that reason. The Messages API (`/v1/messages`) is eligible for both kinds of ZDR, Legacy ZDR and Enterprise Frontier Safeguards ZDR (EFS ZDR, in beta), and for HIPAA readiness. The 1M token context window and fine-grained tool streaming, both on `/v1/messages`, carry the same eligibility under all of these arrangements.

One exception depends on the model. Covered Models require 30-day retention unless the organization qualifies to use them with zero data retention.